**`list_tabs` (browser toolset, Claude beta Messages API)**

`list_tabs` is a tool in the `browser` toolset of the Claude beta Messages API. It lists every open tab and gives three things for each: the tab_id, the title and the URL. Its input type is `BetaBrowserListTabsInput`, for which the API reference shows no fields. A call to it is represented by a `BetaBrowserListTabsToolUseBlock`:

```json
{
  "type": "tool_use",
  "id": "example_id_1",
  "input": {},
  "name": "list_tabs",
  "toolset_name": "browser"
}
```